An agent built with Claude needs its tools run somewhere, and there are three arrangements to choose from. You can run the tools yourself, which is how the Messages API works. You can have tool execution provided for you while still operating the process it happens in, which describes the Claude Agent SDK. Or you can let Anthropic host tool execution, and the build path that does so is Claude Managed Agents.